**Why a second review after a push is shorter**

A developer pushes a follow-up commit to a GitHub pull request and sees that Claude's new review talks mostly about the fresh changes, with fewer 🟡 Nit and 🟣 Pre-existing comments. That is how Claude Code Review handles any later review that begins by itself, such as one triggered by a push: attention goes to the code changed since the last review, and minor issues and bugs that predate the pull request are posted less often.